Managed Agents in the Claude Console can call a private MCP server exposed through an Anthropic MCP tunnel. The user opens **Managed Agents → Sessions**, starts a new session, chooses **Create new agent** in the agent picker, clicks **+ MCP Server** and selects the tunnel. **Subdomain** is set to the route configured in the tunnel's proxy, such as `echo`. **Path** is set to `mcp` for the sample server of the `/create-docker-mcp-tunnel` command, because FastMCP's `streamable-http` transport serves at `/mcp`.